**Auditing Claude Tag without merging two logs**

Reviewing who altered Claude Tag settings does not require one search for claude.ai and a second for API traffic. Both routes write identical events to one place, apart from a small number of changes such as replacing a secret, which need separate attention in the review. That place is the Activity Feed, and a single query against it covers manual edits as well as calls to the beta Claude Tag API used by Claude Enterprise organizations.